Each night a job behind a hiking-trail guide has Claude Fable 5 assemble tables of campgrounds, chasing details across several linked pages, and lately it finishes after the morning publish time. Lowering effort, the per-request setting that trades cost for intelligence, can also shorten the clock. Anthropic measured this on DeepWideSearch, a benchmark of 220 questions in 15 domains, each combining many-row collection with multi-hop retrieval, using 3 runs per configuration. Claude Fable 5 took 4.5 minutes per problem at `low` effort, compared with 7.9 minutes at its default effort. At `low` it also matched an orchestrator with a Claude Sonnet 5 worker at 29% lower cost. Effort is a tradeoff lever, so the developer should set `low` on a sample of tables and check both the finish time and row accuracy before changing the nightly job.